**Q: Found this in a gateway log with the model name stripped out. Which Claude model sent it?**

```text
"thinking.type.disabled" is not supported for this model. Thinking defaults to adaptive mode when not specified; use "thinking.type.enabled" with "budget_tokens" for extended thinking.
```

That wording belongs to Claude Mythos Preview. It is the 400 `invalid_request_error` that the Claude API returns when a request to that model tries to turn thinking off, which it can't do because the model always thinks.

Read past the first sentence when matching, since another Claude API error for always-thinking models opens with the same words and then recommends `"thinking.type.adaptive"` with `low` effort. For the Claude Mythos Preview request, remove `thinking` and lower the effort level.